The "Introduction" part of the Claude Academy course "Introduction to Model Context Protocol" holds two lessons. "Introducing MCP" comes first, and "MCP clients" follows it. MCP is the abbreviation for Model Context Protocol. These two lessons are the opening entries of the course outline, and the part called "Hands-on with MCP servers" comes right after them.